# Troubleshooting: the Claude Enterprise domain claim deadline passed

A domain claim by a Claude Enterprise admin closes personal Claude accounts on the company's email domain. These entries cover a deadline that went by without a choice.

**My personal account is gone.**
With no choice made in time, the account closes and is deleted with its data, per Anthropic's data retention practices. Look for an email with a data download link. The download omits artifacts and the original files you uploaded.

**The download link won't open.**
It works only while you're signed in to Claude with the same email address, expires after 24 hours, and may work just once. If it has expired or still fails, contact Support. An Owner of your organization may need to reach out for you.

**I can't sign in.**
Account closure signs you out on all devices. Go to claude.ai, enter your work email, and follow the redirect to your company's single sign-on (SSO) login page. Failure there can mean you aren't set up in the company's identity provider yet, so contact your IT admin. The download link won't open until you can sign in.

**No link arrived.**
Claude for Teachers and FERPA-covered accounts aren't sent one. They have to export and download before the deadline, or before choosing "Start fresh": Claude for Teachers at Organization settings > Data and privacy, FERPA-covered accounts at Settings > Privacy. Anyone on those accounts who can't export should contact Support before that point.

**Apple is still charging me.**
Anthropic can't cancel or refund a Pro, Max, or Ultra plan bought through the Apple App Store, and billing continues until you stop it. On your iPhone or iPad, open the Settings app, tap your name, tap "Subscriptions," find the Claude subscription, and tap "Cancel Subscription."